**Q: After Claude Code rebuilt `installed_plugins.json`, will it restore my plugins from that `.kept` file on the next restart?**

It won't. Claude Code never reads the `installed_plugins.unreadable.<date>.<hash>.kept` file back. When you see `installed_plugins.json could not be read and was rebuilt`, recovery is up to you: open the `.kept` file at the path `claude plugin list` prints, check which plugins the old file recorded, and reinstall the ones you're missing from your shell:

```shell
claude plugin install <name>@<marketplace>
```

Don't put this off indefinitely. The kept file ages out on the schedule set by Claude Code's `cleanupPeriodDays` setting, and after that you can no longer consult it to see what used to be installed.